To keep the session list centered on live work, finished sessions have to leave it. The signal for that is the pull request tied to a session: once the PR is merged, or once it is closed, the session archives itself. Anthropic built this self-archiving behavior into the sidebar of the Claude Code desktop app as part of the April 2026 redesign.